# Onboarding memo: what our agent team builds on the Messages API

Welcome to the team. We write our own agent loop on Claude's Messages API, which gives direct prompting access to the model and suits custom loops with fine-grained control. An agent loop, or agentic loop, is a series of requests in which Claude works through a task step by step. Here are the pieces that you will meet first.

**The foundation.** The Messages API is available on every Claude model. It is eligible for HIPAA readiness and for zero data retention, with one exception to remember: zero data retention has restrictions for the models that Anthropic designates as Covered Models.

**Reaching other systems.** Tool use is the feature through which a developer hands Claude tools, so that Claude can call external services and APIs from within the Messages API. Our weather and calendar lookups are built this way.

**Operating interfaces.** Two tools have similar names and different targets. The computer use tool controls desktop computer environments. The browser use tool lets Claude navigate webpages, read them and interact with them, and the browser is one that we, the developers, run.

**Pacing token use.** Task budgets let us state a token budget for an entire agentic loop through `output_config.task_budget`. The budget is advisory, so describe it that way in design reviews and don't present it as an enforced cap.